**Building the backend for a session sidebar**

A product built on an agent, whether a desktop app, an IDE extension or an internal chatbot, needs a backend that lists past conversations, reads them, renames them, tags them and branches them. One way to build it is a FastAPI route, and another is an Electron IPC handler. Either can wrap the session management functions of the Claude Agent SDK, because those functions are not tied to any UI. In the Python package they include `list_sessions()`, `rename_session()` and `tag_session()`, available from v0.1.51.